**Q: I have eight quarters of revenue for an S&P Global earnings-preview-beta report, so the year-over-year growth chart should show eight bars, shouldn't it?**

No, it will typically show four. In the report template of S&P Global's earnings-preview-beta skill, the revenue growth bar chart includes only quarters where year-over-year (y/y) growth can be computed, meaning both the current quarter and the year-ago quarter exist in `financials.csv`. Eight quarters of raw data typically yield 4 bars, not 8, and you should not pass labels for quarters lacking y/y data. Positive growth is drawn in green and negative growth in red, with no legend. The template's sample call uses four labels:

```js
createRevGrowthChart('chart-rev-growth',
  ['Q1 FY25','Q2 FY25','Q3 FY25','Q4 FY25'],
  [6.0, 4.8, 3.1, 2.7]
);
```